**Q: How many tools does the Check payroll server for Claude have?**

Over 270 tools, spread across 18+ toolsets, according to the Check listing in the Claude marketplace on claude.com. Check is a US payroll infrastructure platform, and this server links Claude to the Check Payroll API. Both figures are given as lower bounds, not exact counts. The toolsets also matter for access, since the server supports per-toolset filtering to scope what is available, and `list_toolsets` and `search_tools` appear among the tools that the listing names.